# Design note: one agent with desktop, browser and shell tools

**Goal.** The agent uses the Claude API to operate desktop applications, complete steps inside webpages, and edit files.

**Tool declaration.** Everything goes in a single `tools` array. The computer use toolset, `computer_toolset_20260801`, provides screenshot, mouse and keyboard actions. The bash tool and the text editor tool are listed beside it, and custom tool definitions are added in the same manner. For the steps confined to webpages, the request also declares the browser use tool.

**Routing.** The browser and computer toolsets run independently, and some of their member tools (individual actions) have identical names, including `screenshot` and `key`. The dispatcher therefore reads `toolset_name` together with `name`. This block goes to the desktop executor because its `toolset_name` is `"computer"`:

```json
{
  "type": "tool_use",
  "id": "toolu_01Yc5h8UmZ2xNv4qA7bP9fRd",
  "name": "scroll",
  "toolset_name": "computer",
  "input": {
    "coordinate": [500, 400],
    "scroll_direction": "down",
    "scroll_amount": 3
  }
}
```

It asks for three downward wheel clicks at `[500, 400]`. Each toolset has a coordinate frame of its own, so that point is interpreted in desktop screenshot pixels, not in the browser tool's frame.

**Components to supply.** A custom setup consists of a virtualized or containerized environment, code implementing the computer use actions, an agent loop that calls the Claude API and executes the `tool_use` results, and an API or UI through which a user starts the loop. The reference implementation at https://github.com/anthropics/claude-quickstarts/tree/main/computer-use-demo includes all the components needed for Claude to use a computer and is meant as a starting point.